Three machines are involved in a climbing gym's route-description writer: the developer's laptop, a remote box he reaches by terminal only, and the build pipeline. He'd like to stop copying a long-lived secret to each of them.

For his own development, Anthropic's `ant` CLI offers a login with no static key to manage. `ant auth login` opens a browser, exchanges for a short-lived token and stores an OAuth profile, a saved set of settings and tokens that later `ant` and SDK calls pick up.

```sh
ant auth login                # laptop with a browser
ant auth login --no-browser   # remote host without one
```

The second form prints the authorize URL and accepts the code back in the terminal. The pipeline is a different case. Interactive login is for development on your own machine, and non-interactive workloads (CI, servers, containers) use Workload Identity Federation instead.